**Software or HSM protection from the gcloud CLI**

One flag separates a software-protected Google Cloud KMS key from the HSM-protected key that Anthropic strongly recommends for customer-managed encryption keys (CMEK). This example leaves out `--protection-level=hsm` and so produces software protection, in `us-east5`:

```bash
gcloud kms keys create <your-key-name> \
  --project=<your-project-id> \
  --location=us-east5 \
  --keyring=<your-keyring-name> \
  --purpose=encryption \
  --labels=anthropic-org-<ORGANIZATION_UUID>=true
```

Adding the flag selects HSM. The label takes the lowercase Anthropic organization ID. If no key ring is available to hold the key, one is made beforehand:

```bash
gcloud kms keyrings create <your-keyring-name> \
  --project=<your-project-id> \
  --location=us-east5
```